Kwame, a DevOps engineer, plans to have a model draft a deployment-log reviewer for his Claude Code plugin. Before trying it, he wants to know what the drafting request actually demands, so he can judge the result.

The AI-assisted generation prompt in the plugin-dev toolkit's agent-development skill sets five requirements. The model is asked to:

1. Extract the core intent and responsibilities.
2. Design an expert persona for the domain.
3. Create a comprehensive system prompt, the text that defines the agent's behavior.
4. Create an identifier (lowercase, hyphens, 3-50 characters).
5. Write a description with triggering conditions and a short prose summary of trigger scenarios.

The system prompt must cover clear behavioral boundaries, specific methodologies, edge case handling, output format, and a "When to invoke" section listing 2-4 trigger scenarios as prose bullets. Kwame can check the draft against each item.